After a day of running a workshop exercise, Lucía's scratch project is cluttered with throwaway agent conversations and a few branched copies. She wants an empty slate for tomorrow's group and had been about to hunt for the files by hand.

A short loop with the Claude Agent SDK for Python (`claude-agent-sdk` v0.1.51 or later) clears them. `list_sessions()` returns every session in the project directory, including forks made with `fork_session()`, and `delete_session()` removes each one:

```python
from claude_agent_sdk import delete_session, list_sessions

for s in list_sessions(directory=DEMO_DIR):
    delete_session(s.session_id, directory=DEMO_DIR)

remaining = list_sessions(directory=DEMO_DIR)
print(f"{len(remaining)} session(s) remaining.")
```

Every call is a hard delete that removes the transcript file, so Lucía checks that `DEMO_DIR` points at the scratch project and not at one with conversations she wants to keep. Once the loop finishes, the final line reports `0 session(s) remaining.`